**I've built agent loops before. For `web_search` on the Claude API, where do I put the "search again if results are thin" logic?**

You don't write it. Server-executed tools run their own loop inside Anthropic's infrastructure. Claude searches, reads what comes back, decides whether another search is needed, and keeps iterating without your application taking part. One request from you can therefore cover several web searches, or several runs of `code_execution`, before any response arrives. The `server_tool_use` blocks in the response show what ran.

That internal loop has an iteration limit. If Claude is still working when it reaches the cap, you get `stop_reason: "pause_turn"` and continue by re-sending the conversation. Your own `while` loop on `"tool_use"` is for client tools.